**One inbox URL, many subscriptions**

A platform engineer at a marketing agency runs a single receiving endpoint for dozens of alerts from MCP servers. To tell them apart, she planned to invent her own label for each one and pass it to the server.

The MCP Events extension (SEP-3415, created 2026-10-05, status Final) already provides a routing handle. The `events/subscribe` response for a webhook subscription returns an `id`, such as `sub_a3f1c8e2b0d49f7e`. The server derives it deterministically from `(principal, delivery.url, name, arguments)`, where the principal is the MCP identity also used to authorize tools. The client never generates or sends it.

Every webhook POST carries the value in the `X-MCP-Subscription-Id` header, so her endpoint reads that header and looks up the right handler. Because the `id` is stable across refreshes and server restarts, her routing table stays valid after either.